Working out which Zoom classic OAuth scope goes with a given API call means matching scope names to their descriptions and associated APIs. Zoom's developer page at https://developers.zoom.us/docs/integrations/oauth-scopes/ is cited as the origin of one such mapping, which ships with the Zoom plugin for Claude in Anthropic's knowledge-work-plugins repository on GitHub. That plugin lives under `partner-built/zoom-plugin`, and the mapping sits among the references of its OAuth skill in a file named `classic-scopes.md`.